**Q: I was told I must enable the PowerShell tool before a Claude Code hook can run PowerShell. True?**

That's mistaken. To run a command hook in PowerShell, add this field to that individual hook:

```
"shell": "powershell"
```

Claude Code hooks spawn PowerShell directly, so the setting works regardless of `CLAUDE_CODE_USE_POWERSHELL_TOOL`, the variable that turns the PowerShell tool on or off.

The advice you heard does hold for two similar-looking settings. `"defaultShell": "powershell"` in `settings.json`, which routes interactive `!` commands, and `shell: powershell` in skill frontmatter both require the PowerShell tool to be enabled. The per-hook `shell` field is the one that doesn't.